`npm install -g npm@latest` is one way to move npm from 12.0.x to 12.1 or later, which is the first step before saving `allow-scripts` for Claude Code. That setting lets npm 12 run Claude Code's postinstall step on a global install.

```bash
npm --version
npm install -g npm@latest
```

Run the update when the first command prints 12.0.x. On that version, once the setting is saved, project installs started by an `npx` tool or an `npm run` script can fail with `EALLOWSCRIPTS`. If the update fails with `EACCES`, use the native installer rather than `sudo`.